**Q: Can my code ask Anthropic's API which models exist, or get details on one whose ID I already have? I'm on the TypeScript SDK.**

The `client.models` resource in the Anthropic TypeScript SDK handles both cases. `list` calls GET /v1/models and returns a `ModelInfosPage`. `retrieve` looks up a single model: pass the model ID first, and it calls GET /v1/models/{model_id} and returns a `ModelInfo`.

```
client.models.list({ ...params }) -> ModelInfosPage            // GET /v1/models
client.models.retrieve(modelID, { ...params }) -> ModelInfo    // GET /v1/models/{model_id}
```

Watch the spelling when you import or annotate types: the page type is `ModelInfosPage`, with the plural "Infos", and the single record is `ModelInfo`.